A new account executive has just added a company data assistant to Claude and wants to ask about her open deals. She is not sure which login to use or whether anything must be set up first.

For Coefficient SuperAgent, the data agent listed in the Claude marketplace, getting started means signing in with a work account. There is one requirement on the workspace: it needs at least one connected data source, meaning a business system from which SuperAgent can draw answers. If nothing is connected yet, SuperAgent can give her the link to connect one. SuperAgent connects only to systems that the company's admin approves.